**My understanding is that Anthropic's product-management plugin wants Architecture Decision Records for more than just architecture, like product strategy calls too. Right?**

Right. An Architecture Decision Record (ADR) documents an important decision for future reference, and the plugin's stakeholder-update skill recommends one in five situations. Strategic product decisions qualify, such as which market segment to target or which platform to support. So do significant technical decisions, including architecture choices, vendor selection and build vs buy. Controversial decisions where people disagreed get one so the rationale is preserved. Decisions that constrain future options, like choosing a technology or signing a partnership, also count. The last case is any decision you expect people to question later, where the context should be captured while it is fresh.